**A colleague's snippet says `cma-onprem-egress`, but we don't use the old names**

*Self-hosted Claude Managed Agents on Kubernetes, first installed at 0.14. Our server values file has `earlierNames: false`. Do I paste the gateway snippet as is?*

Change both values first. The `cma-onprem` and `cma-onprem-egress` pair belongs to deployments with `earlierNames: true`. With `false`, the block reads:

```yaml
egress:
  gateway:
    serverService: cma-server
    serverEgressService: cma-server-egress
```

Add it to every sandbox values file that has `egress.mode: gateway`. The requirement covers deployments first installed at 0.15.0 or earlier, whichever way `earlierNames` is set, and a gateway-mode file that doesn't name the server's two Services makes `helm upgrade` fail.